A data team manager keeps his company's data in Snowflake. Knowing that the company also has a spending commitment with Anthropic, he asks whether anyone has used that kind of commitment to help pay for the place where their data is stored.

According to Anthropic, two companies have. The customer spotlight in the Claude Marketplace announcement of September 23, 2026 says that Power Digital and ThoughtSpot used the marketplace to put part of their Anthropic commitments toward Snowflake, where their data lives.

This is possible because the Claude Marketplace lets customers use a portion of their committed Anthropic spend on Claude-powered software, and Snowflake is among the companies Anthropic named, along with CrowdStrike, Cursor, Harvey, Legora and Lovable. The same spotlight reports that CodeRabbit did likewise with Vercel, where its coding agents run.